**Validating values after extraction**

Validation of values pulled from clinical notes happens after extraction in Anthropic's clinical-note-extract skill (anthropics/healthcare), and it is done by the orchestrator's validation pass rather than by the worker that read the note. The pass decides what to do by looking at a `kind` field, and any parameters sit beside it in the shape `{kind, ...params}`. This object goes under the optional schema key `check`, which the worker can see although it never executes it.

```json
"check": {"kind": "terminology", "via": "icd10cm"}
```